To show whether a Claude Enterprise skill pays for itself, subtract its cost per use from an estimate of what one run is worth, then multiply by total uses. A call-prep skill that costs $0.90 per run and is valued at about $20 nets $19.10 each time it is used. The admin supplies the value estimate, while cost per use and total uses come from the CSV export of the Skills view in Analytics. This per-skill ROI analysis currently happens outside the product, in the admin's own spreadsheet.